**`kubectl -n cma logs deployment/cma-dispatcher` when verifying a migration**

This command prints the log of the dispatcher, which assigns sandbox pods to sessions in self-hosted Claude Managed Agents:

```bash
kubectl -n cma logs deployment/cma-dispatcher
```

Read it if the test of a `v1beta1` migration fails. That test has two parts: a new session runs a command, and an older session runs one too. Any maintenance exclusion stays in place until both succeed and neither version check shows `v1alpha1`.